**I'm new to this. What's the overall workflow for building an evaluation for an MCP server?**

The mcp-builder skill in Anthropic's anthropics/skills repository describes five steps in its evaluation guide:

1. Documentation Inspection
2. Tool Inspection
3. Developing Understanding
4. Read-Only Content Inspection
5. Task Generation

You begin with the target API's documentation, move to the server's tool definitions, repeat those two until you understand them well, and then explore real content with read-only calls. The final step, Task Generation, produces 10 human-readable questions. An LLM should be able to answer them using the MCP server, and they should follow all of the guide's rules for questions and answers.